The Review framework section of the practice profile in Anthropic's product-legal plugin lists the categories checked on every launch, noting for each what is checked and what triggers escalation. The cold-start-interview skill tells Claude to use the company's own categories, extracted from the seed documents (past launch reviews) and the interview. If the company has none, Claude is to offer the 7-category framework from the plugin's launch-review skill.